**Repeated spans after a retried delivery**

The same Claude OpenTelemetry span can reach an observability platform more than once, and a retried delivery is one cause. Where the platform keeps the copies, a token sum includes that span's usage repeatedly and comes out too high. Check whether your platform drops duplicates. If it doesn't, treat spans that share both of two identifiers as one span: the trace ID and the span ID.